**A skill that works by day and is missing at night**

Wei enabled a changelog-writing skill on his claude.ai account. It's available whenever he starts a session himself, but his nightly scheduled run doesn't have it.

His sessions run in a Claude Code self-hosted environment (public beta on Team and Enterprise plans). When a person starts their own session, Claude Code downloads the skills enabled for their claude.ai account into that session's config directory. Two kinds of session are exceptions: a cloud scheduled task run doesn't get its owner's skills, and a session that sends model requests to Bedrock or Agent Platform downloads none.

For a skill those sessions need, Wei has two options. He can have it added to the runner image, whose skills apply to sessions as part of the user-level baseline. Or, outside a project thread, he can commit it to the repository's `.claude/skills/`.